**Q: I made our IT lead an owner of our main organization in Claude for Government, but she still can't see the tenant admin portal. Did I miss a step?**

Yes. In Claude for Government, tenant administrator is a membership list of its own, and it is separate from any role a person holds inside an organization. Making your IT lead an organization owner doesn't put her on that list, so the tenant admin portal stays closed to her until a tenant administrator adds her on the Admins page.

The separation works in the other direction too. Adding someone as a tenant administrator doesn't make them an owner of any organization. If a person needs both, you assign the organization role and the tenant administrator membership as two separate actions.